Darius, a contractor, inherited a monitoring script that requests ten rate-limit entries for a workspace and stops there. The dashboard is missing several groups, and nothing in the script asks for more.

The script calls the Claude API's List Workspace Rate Limits endpoint with `limit=10`, which caps the items per page and can truncate the result. The response then carries `next_page`, an opaque cursor for the next page of results. Darius passes that string back unchanged as the `page` query parameter:

```bash
curl -G "https://api.anthropic.com/v1/organizations/workspaces/$WORKSPACE_ID/rate_limits" \
    --data-urlencode "limit=10" \
    --data-urlencode "page=$NEXT_PAGE" \
    -H 'anthropic-version: 2026-10-21' \
    -H "Authorization: Bearer $ANTHROPIC_API_KEY"
```

Here `$NEXT_PAGE` holds the previous response's `next_page` value. He repeats the call until `next_page` is `null`, which means that no entries remain. Dropping `limit` altogether also fixes the dashboard, because every matching entry then comes in a single page.